Staying under the Claude Tag API's own limits doesn't guarantee that channel setup goes through, because Slack's rate limits can also cause that request to return `429`. In this beta API for Claude Enterprise organizations, a client doesn't need to work out which limit it hit before retrying. After every `429`, it pauses for a number of seconds and then sends the request again, and the response gives that number in the `retry-after` header.